Two pull requests merge a minute apart in the repository of a hotel concierge bot, and two pipeline runs begin syncing agent files to the Claude API together. The developer assumed the tool would block the overlap.

`ant apply`, the `ant` CLI command doing the sync (version 1.30.0 or later), should run one at a time. Its own guard is narrow: it stops a second run only when the same user runs both on the same machine with the same lockfile, the `claude-lock.json` file that records resource IDs. The GitHub Actions workflow has to serialize runs itself:

```yaml
jobs:
  apply:
    runs-on: ubuntu-latest
    concurrency: ant-apply
    steps:
      - uses: actions/checkout@v5
        with:
          ref: main
```

`concurrency: ant-apply` on the job allows one apply at a time. `ref: main` checks out the tip of `main`, so a queued run has the lockfile commit from the previous run.